Amélie types on a Mac keyboard and relies on Option for special characters. In WebStorm's terminal, where she runs Claude Code, the Option key is being captured unexpectedly and her characters don't come through.

The setting to look at belongs to the Claude Code plugin for JetBrains IDEs: **Enable using Option+Enter for multi-line prompts**, found under **Settings → Tools → Claude Code [Beta]**. It applies to macOS only and, as its name says, enables Option+Enter for prompts that span several lines. When Option gets captured unexpectedly, the fix has two parts. Amélie turns that setting off, and she also clears the **Use Option as Meta key** checkbox in **Settings > Tools > Terminal**. The setting requires a terminal restart, so she restarts the terminal before testing again.